Setting limits on an AI agent's actions, reviewing afterward what it did, and confirming that those limits are actually in place are the three abilities Anthropic attributed to one product pairing on September 28, 2026. Customers get them, Anthropic said, by using its agent API suite, Claude Managed Agents, with NVIDIA's open source runtime software, OpenShell.